Turning an MCP tool's parameter name into an HTTP header name automatically runs into mismatches. A JSON Schema property name is case-sensitive and may hold any Unicode character, whereas a header name ignores case and allows only ASCII. Nested properties would further require a complex scheme for constructing names. SEP-2243, the Streamable HTTP header proposal created 2026-02-04, avoids all three problems by having the tool author state the header name explicitly in the `x-mcp-header` extension. The SEP is a Final historical record, and changes made after finalization are found in the current MCP specification.